A solutions architect reviewing an example multi-agent design asks how the main agent is told where the company's money records are kept and which helpers it can hand work to. In the Chief of Staff example among the Claude Agent SDK recipes in Anthropic's claude-cookbooks repository, the agent's CLAUDE.md context file ends with a reminder that covers both points:

"Remember: As Chief of Staff, you have access to financial data in the financial_data/ directory and can delegate specialized analysis to your subagents (financial-analyst and recruiter)."

Subagents are the helper agents to which the main agent can delegate specialized analysis. The reminder names two of them, `financial-analyst` and `recruiter`, and it names one data location, the `financial_data/` directory. The wording says the agent "can delegate", which describes an option available to it. The full file is at `claude_agent_sdk/chief_of_staff_agent/CLAUDE.md`.